# Study notes: remove, preserve, re-measure

One way to remember a move from Claude Opus 5 to Claude Fable 5.2 is to sort the work by verb.

## Remove

- `speed: "fast"` comes out of Claude Managed Agents configurations. It also comes out of Messages API requests on the Claude API when the target model has no fast mode there.
- `strict: true` and `output_config.format` come out in organizations with customer-managed encryption keys (CMEK). Structured outputs work for such organizations on Claude Opus 5 but not on Claude Fable 5.2, so application code takes over output validation.
- The `fast-mode-2026-02-01` beta header is optional cleanup. Claude Fable 5.2 doesn't need it and doesn't fail when it is present.

## Preserve

Earlier turns stay as they were. An application that builds `messages` on its own should only append, because changing previous content invalidates the Claude Fable 5.2 thinking blocks (the blocks holding the model's reasoning) that come after it. A test run against `claude-fable-5-2` should end with every `prefix_binding_mismatch` entry fixed.

## Re-measure

Prices are in USD per million tokens.

| Model | Input | Output | Prompt cache read |
|---|---|---|---|
| Claude Opus 5 | $5 | $25 | $0.50 |
| Claude Opus 4.8 | $5 | $25 | $0.50 |
| Claude Fable 5.2 | $8 | $40 | $0.20 |

The two Claude Opus rows match, so one standard-price baseline serves a migration from either model. Requests that keep fast mode need their own comparison: Claude Fable 5.2 charges $16 for input and $80 for output in fast mode, against $10 and $50 for Claude Opus 5.